Rosa is rewriting a Model Context Protocol (MCP) server for a furniture shop so that the cart no longer lives in the connection. She has spent an afternoon searching the schema for the official type that a cart identifier must follow, and she has found nothing.

No such type exists. SEP-2567, "Sessionless MCP via Explicit State Handles" (created 2026-03-11, status Final), describes state handles, identifiers that a creation tool returns and later tools accept, as a tool-design pattern rather than a protocol feature. Its guidance for servers is non-normative, so Rosa may shape her handles to suit her domain. A plain string field is enough:

```jsonc
{ "content": [{ "type": "text", "text": "Created basket bsk_a1b2c3" }],
  "structuredContent": { "basket_id": "bsk_a1b2c3" } }
```

SEP-2567 is preserved as a historical record of the accepted design, and the current MCP specification holds the authoritative requirements.